The `content` of a Claude Messages API response should stay unchanged when it is added to `messages` as an `assistant` message in a later request. That array can hold more than text: it may contain `thinking` blocks and `tool_use` blocks. During tool use, those blocks must be sent back to the API as they came.